**`Content is user-generated and unverified.`**

This message appears in place of the publisher's name on a publicly shared Claude Code artifact, an interactive page published from a session to claude.ai. Viewers of the public link see it unless they are signed-in members of your organization or you've added the artifact to your Claude profile. With the artifact on your profile, those outside viewers see your username. Signed-in viewers in your organization see your name in a public artifact's page header, and in the title menu of an artifact shared within the organization.